# How to add a file to a Managed Agents session on Claude Platform on AWS

These steps use curl and the beta Add Session Resource endpoint, which attaches an uploaded file to a session.

1. **Have the file's ID ready.** The required `file_id` must identify a file that has already been uploaded, and it can be 1 to 128 characters long.

2. **Set the environment variables.** The command below reads `AWS_REGION`, `AWS_ACCESS_KEY_ID`, `AWS_SECRET_ACCESS_KEY`, `AWS_SESSION_TOKEN`, `ANTHROPIC_AWS_WORKSPACE_ID` and `SESSION_ID`.

3. **Send the signed request.** The region appears twice, once in the host name and once in the `--aws-sigv4` value. The access key pair goes in `--user`, the session token in `x-amz-security-token`, and the workspace in `anthropic-workspace-id`.

```bash
curl https://aws-external-anthropic.$AWS_REGION.api.aws/v1/sessions/$SESSION_ID/resources \
    -H 'Content-Type: application/json' \
    -H 'anthropic-version: 2026-10-21' \
    -H 'anthropic-beta: managed-agents-2026-04-01' \
    --aws-sigv4 "aws:amz:$AWS_REGION:aws-external-anthropic" \
    --user "$AWS_ACCESS_KEY_ID:$AWS_SECRET_ACCESS_KEY" \
    -H "x-amz-security-token: $AWS_SESSION_TOKEN" \
    -H "anthropic-workspace-id: $ANTHROPIC_AWS_WORKSPACE_ID" \
    -d '{
          "file_id": "file_011CNha8iCJcU1wXNR6q4V8w",
          "type": "file",
          "mount_path": "/uploads/receipt.pdf"
        }'
```

   The version header, the beta header and the JSON body are the same ones used in the request to api.anthropic.com, so a body written for that host carries over unchanged.

4. **Read the result.** The endpoint returns a `BetaManagedAgentsFileResource` object. Its example 200 response has six fields: an `id` such as `sesrsc_011CZkZBJq5dWxk9fVLNcPht`, the `file_id`, the `mount_path`, a `type` of `"file"`, and the timestamps `created_at` and `updated_at`. Compare `mount_path` with the location you expect in the container.